**Comparing three tool groups in atlasFindings**

The atlasFindings plugin for eSentire Atlas, listed on the Claude marketplace, supplies 19 tools whose names cover tickets, findings, assets, vulnerabilities, missing patches, signal data, organizations and child customers. Fifteen of them fall into the three groups compared here, and the groups differ in size and in the verbs that open their names.

| Group | Count | Tool names |
|---|---|---|
| Tickets | 6 | `create_ticket`, `get_ticket`, `get_ticket_comments`, `get_ticket_options`, `list_tickets`, `update_ticket` |
| Assets, vulnerabilities and patches | 5 | `get_asset`, `list_assets`, `get_vulnerability`, `list_vulnerabilities`, `list_missing_patches` |
| Organizations and customers | 4 | `find_org_list`, `get_organization`, `get_organization_tree`, `verify_child_customer` |

Four verbs appear in the ticket group: create, get, list and update. Three of its six names begin with get, covering the ticket, its comments and ticket options.

Only two verbs, get and list, appear among the asset, vulnerability and patch tools. Assets and vulnerabilities each come as a pair, with a singular get name and a plural list name. Missing patches have a list tool alone.

The organization and customer group holds the two verbs that occur nowhere else in atlasFindings. `find_org_list` is the only name that starts with find, and `verify_child_customer` is the only one that starts with verify. Its other two names, `get_organization` and `get_organization_tree`, use the get prefix seen in the other groups.